**Fifty channel rules, and a silent join in admin-only Slack channels**

Admins who had reached the cap of 20 channel rules gained room for 50 on October 7, 2026; the new cap applied per workspace and also to the organization-wide Slack page. On the same date, Claude stopped posting its intro when joining a Slack announcement channel, the kind in which only admins can post. Both were Claude Tag changes listed under the Claude Code 2.1.293 release.